`transcripts_storage` and `safeguards_storage` both belong in the Admin API request that creates an Enterprise Frontier Safeguards (EFS) workspace on Claude Platform, and each is set to the company's bucket. Their spelling varies by language:

| Field | Java, PHP | C#, Go |
| --- | --- | --- |
| `safeguards_storage` | `safeguardsStorage` | `SafeguardsStorage` |
| `transcripts_storage` | `transcriptsStorage` | `TranscriptsStorage` |

Use a single bucket for the pair. With different buckets, Safety Cases and Transcripts (readable copies of prompts and responses) might not arrive.